The conference speaker tracker in Claude Academy's example, which Claude built from Gmail confirmations, had four sections. The Speaker Directory listed each speaker with color-coded bio status, green if submitted and yellow if pending. The Production Overview gave session counts by time slot using automatic formulas. The Technical Production sheet was formatted for the A/V vendor. Materials Tracking showed the speakers who had not yet submitted bios, with their contact information.